Caller permissions are a separate requirement from the role's own permissions when preparing Claude Managed Agents scheduled deployments (beta) on Claude Platform on AWS. The caller is the IAM principal that sets the role in an agent's `execution_identity` field, which names the role that each run creates its session as. That principal needs `iam:PassRole` on the role, and the role has to be in the same AWS account. Be aware that no managed policy grants `iam:PassRole`.